**Location of the Claude Tag access toggle**

The Claude Tag access toggle sits at **Claude's access > Channels > Slack** (claude.ai/admin-settings/claude-tag/channels/slack). Open the **Advanced** tab there and look under **Access**. The toggle controls who in the Slack workspace can use Claude at all. Its label depends on the plan: **Restrict to roles with Claude Tag access** on Enterprise and **Restrict to your organization** on Team. Changing it requires being an Owner of the Claude organization.